**I mostly care about individual candidates and roles. Am I right that the Gem plugin for Claude can both look up a person and leave a note on them?**

That matches the tools shown for Gem in the Claude marketplace. The Gem MCP, which connects Gem recruiting data to Claude, lists `get_person` for fetching a person and `add_note_to_person` for adding a note to one. Those two belong to a set of six tools that deal with recruiting records:

- `get_application`
- `get_job`
- `get_opening`
- `get_person`
- `get_tasks`
- `add_note_to_person`

Five of the six are `get_` tools, covering applications, jobs, openings, people and tasks. Jobs and openings each have a separate tool.